The Workload identity page in the Claude Console (`platform.claude.com/keys/workload-identity`) is where you connect a workload identified by Idira Secure Workload Access (SWA). Click **Connect workload** to open the wizard, choose **New provider**, and then choose **Custom OIDC**. The wizard creates what Workload Identity Federation needs for the workload: a federation issuer, a federation rule, and a service account. The values you would enter in the wizard can also be sent to the Admin API instead.